**Parsing question. I want to route `external_key.recovered` to the team that owns the workspace. Which property has the workspace ID?**

None does. In Claude's organization webhooks (beta), encryption key events identify the customer-managed key and the organization only, since several workspaces can use one key. Both `external_key.failed` and `external_key.recovered` have this shape:

```json
{
  "type": "event",
  "id": "whe_8c1d5e2a9f4b7036d1e8a5c2f9b40d73",
  "created_at": "2026-11-20T09:14:07.482913Z",
  "data": {
    "type": "external_key.recovered",
    "id": "ekey_011CZkZFr7KpXc4nMgSvQh3w",
    "organization_id": "org_011CZkZBj9RsYd3wNcHvKq6t"
  }
}
```

The key's ID is `data.id`, prefixed `ekey_`. For routing, match it against `external_key_id` on your workspaces. Make sure your timestamp parser accepts fractional seconds in `created_at`, and read that value as the moment Anthropic first tried to send the event. It isn't the time the key failed or recovered.